# Code review: setup notes for testing modern MCP with the MCP Inspector

A teammate submitted these steps for running one of the Inspector's composable test servers, which reproduce legacy (before the 2026-07-28 MCP revision) and modern (as of it) behavior from JSON configs.

```bash
git clone https://github.com/modelcontextprotocol/inspector
cd inspector && npm install && npm run build
node test-servers/build/server-composable.js --config test-servers/configs/logging-modern-http.json
# Connect to the port listed in the config. Leave the era alone.
```

**Comment 1: a build step is missing.** The test servers have their own build, run from `clients/web`. Return to the repo root afterwards, since the server is started from there.

```bash
git clone https://github.com/modelcontextprotocol/inspector
cd inspector && npm install && npm run build
cd clients/web && npm run test-servers:build && cd ../..
node test-servers/build/server-composable.js --config test-servers/configs/logging-modern-http.json
```

**Comment 2: do not assume the port.** If the configured port is busy, the server moves to the next free port. Tell readers to add the URL that it prints on stderr.

**Comment 3: the era must be set.** An untouched server connects as `legacy`, and this config calls for the matching era. The `protocolEra` value (`legacy`, `auto` or `modern`) is changed under **Server Settings** in the web client, or in a catalog or config file:

```json
"protocolEra": "modern"
```

With `modern`, the Inspector pins exactly `2026-07-28` and never falls back, so a non-modern server fails loudly.

**Comment 4: mention the terminal clients.** The CLI and TUI read `protocolEra` from that same file. Passing `--protocol-era modern` overrides the file's value for that run only.